**What are `ACTIONS_ID_TOKEN_REQUEST_URL` and `ACTIONS_ID_TOKEN_REQUEST_TOKEN` for? Is the second one the JWT I give Anthropic?**

The second variable isn't the JWT; it's the credential that you use to ask for it. The GitHub Actions runner exposes both variables inside a job that has `id-token: write`. For Workload Identity Federation with the Claude API, call the URL, send the request token as a bearer credential, and append your audience as a query parameter. The JSON Web Token (JWT) comes back in the response's `value` field, and you save it to a file:

```yaml
- name: Fetch GitHub OIDC token
  run: |
    curl -sS -H "Authorization: Bearer $ACTIONS_ID_TOKEN_REQUEST_TOKEN" \
      "$ACTIONS_ID_TOKEN_REQUEST_URL&audience=https://api.anthropic.com" \
      | jq -r .value > /tmp/gha-jwt
```

The contents of `/tmp/gha-jwt` are what gets exchanged for an Anthropic access token.